**Q: New to this. What does the skeleton of a desktop driver look like in the Anthropic TypeScript SDK, and am I tied to a particular remote-control technology?**

You are not tied to one. The backend for a computer toolset driver can be whatever reaches your desktop: a VNC client, a remote-desktop API or xdotool. Import the base class and two types from the beta helpers, call `super(options)` in the constructor, and override one method per tool. `Backend` below is your own type.

```ts
import {
  BetaAbstractComputerToolset20260801,
  type BetaComputerToolsetOptions,
  type BetaToolsetCallContext,
} from '@anthropic-ai/sdk/helpers/beta/toolsets';
import type { BetaComputerLeftClickInput } from '@anthropic-ai/sdk/resources/beta';

export class MyDesktop extends BetaAbstractComputerToolset20260801 {
  protected backend: Backend;

  constructor(backend: Backend, options: BetaComputerToolsetOptions) {
    super(options);
    this.backend = backend;
  }

  protected override async left_click(ctx: BetaToolsetCallContext, input: BetaComputerLeftClickInput) {
    await this.backend.click(input.coordinate, input.text);
  }
}
```

A real driver also scales the model's screenshot coordinates to display pixels before clicking.